A fresh sign-in or consent link in Claude Managed Agents on Amazon Bedrock (beta) depends on the MCP server, which has to make its request a second time before another link appears. When a person handling an `agent.mcp_elicitation` event (the server's request for human action during a tool call) needs another link, the client's step is to answer that elicitation with `accept`.